# Annotated terminal session: swapping a worker key, flag by flag

An operator of self-hosted Claude Managed Agents on Kubernetes created an environment key by hand for her own workers, the processes that poll the server. She replaces it with `cma-server-admin`, working in the release archive's top directory. A port-forward to the server runs in one terminal. In a second terminal, `ANTHROPIC_API_KEY` holds the server API key.

```bash
echo "$ANTHROPIC_API_KEY" | ./cma-server-admin mint-key \
  -base-url http://127.0.0.1:8400 -env env_01595EKxaaTTGwwY3kyXdtbs -key-file -
```

- `-key-file -` accepts the server API key from the pipe.
- `-base-url` names the server. The local address depends on the port-forward staying up. Had she another address for the server, she could pass that one and skip the port-forward.
- `-env` is the ID of the environment, the same one that the old key belongs to.

The command prints the new key, while the key's ID and expiry go to standard error.

She then sets the new key as `ANTHROPIC_ENVIRONMENT_KEY` for every process that polls and restarts each of them. This comes before revocation because a worker holding a revoked key receives a `401` error and abandons the session it was serving.

To learn the old key's ID, she reuses the three flags:

```bash
echo "$ANTHROPIC_API_KEY" | ./cma-server-admin list-keys \
  -base-url http://127.0.0.1:8400 -env env_01595EKxaaTTGwwY3kyXdtbs -key-file -
```

With no worker left on the old key, she passes its ID as `-key-id`:

```bash
echo "$ANTHROPIC_API_KEY" | ./cma-server-admin revoke-key \
  -base-url http://127.0.0.1:8400 -env env_01595EKxaaTTGwwY3kyXdtbs \
  -key-id etok_01AbCdEfGhIjKlMnOpQrStUv -key-file -
```